`list()`, `delete()` and `archive()` are three session management methods for Claude Managed Agents, all reached through `client.beta.sessions` in the TypeScript SDK. The first lists sessions and can be called with no arguments. The second deletes a single session and the third archives one, each identified by the session ID passed in.

```typescript
const sessions = await client.beta.sessions.list();

// Delete a session
await client.beta.sessions.delete("sesn_011CZxAbc123Def456");

// Archive a session
await client.beta.sessions.archive("sesn_011CZxAbc123Def456");
```